**Can I get Claude to read my teenager's texts or look through their photos using Tinyphone?**

Requests like that are covered by `tinyphone-cannot-do`, a skill in the Tinyphone plugin for Claude that sets out what Tinyphone cannot do, "so an assistant says so instead of pretending." The plugin's listing says the skill is used, for example, when a person asks Tinyphone to read messages, photos or where someone is, or to set up a phone from the chat. In those cases the skill is meant to have the assistant state the limit plainly. Tinyphone's stated purpose is keeping only the apps you choose on a kid's or a parent's iPhone.